Marta builds a reading assistant for a university library. It should open the article links that students paste in, but no address that turns up in the output of its own web tools. Her first idea is an allow list with nothing in it.

The `anthropic_beta_agent` resource of the Anthropic Terraform provider, which defines a Claude Managed Agents agent, rejects that. Its `web_fetch.url_sources.server_tool_results.only.tools` list names the tools whose results contribute fetchable URLs, and it needs between 1 and 128 entries with no repeated name. An empty list is refused. To let no tool's results contribute, she uses "none":

```terraform
# under tools.agent_toolset_20260401.configs.web_fetch.url_sources
server_tool_results = { none = {} }
```

If she later wants search results to count, she can switch to `only = { tools = [{ name = "web_search" }] }`. The accepted names are "web_search" and "web_fetch".